**Q: If I switch a channel to Claude Tag's `thread` mode, is every single post guaranteed its own session?**

No. The reply mode `{"type": "thread"}` (**Start a thread session for every top-level message** in claude.ai) has Claude start a session in a thread under each new top-level message from a workspace member, but some messages don't start one. Avoid building a workflow that assumes one session per post.

Availability is limited too. Your organization might not have the mode, and it's never available in a code channel (one started from another channel), a channel shared with another organization or across workspaces, or a channel where Claude hasn't been used. The Claude Tag API is a beta for Claude Enterprise organizations only.